A script sends a message to a Claude Managed Agents session, reads the event stream until a turn ends, and exits without printing the reply. One cause is an earlier turn that was still running: its completion ended the loop first. This can happen, for example, just after creating a session with a first message, because the agent starts on it at once. The fix is to hold the new message until the session is idle.